**How much code is a Claude browser agent, realistically?**

*I keep picturing weeks of browser plumbing before Claude can open a single page. Am I overestimating?*

You are, if you start from a provider's driver. A driver is the code that operates the browser or desktop for the browser and computer toolsets in Anthropic's Python and TypeScript SDKs (beta). Browser Use, Browserbase, Daytona, and E2B publish their own. With one of those, an agent takes a few lines of code.

Import the driver class from the provider's package. In Python that looks like this, with made-up names standing in for a real package and class:

```python
from anthropic import Anthropic
from example_browser_provider import ExampleBrowser  # made-up provider
```

Swap in the real names, set the driver up the way the provider's docs describe, and pass the instance in `tools` to the SDK's tool runner, which can run the agentic loop.